The score for round three of a travel-booking chatbot looked suspiciously good. Its developer, using the `/claude-api hillclimb` loop to improve the bot against a fixed eval, had read the score as soon as the background run announced that it had exited. Later he found that a third of the results were missing.

A completion notification alone doesn't prove that a hill-climbing eval run finished, so the loop verifies the result on disk before trusting it. Two checks apply in the round's `vN` directory. The file `vN/results.jsonl` should have N×R rows, one for each case and repetition, and `vN/summary.json` should exist. With 60 cases run 3 times each, he should see 180 rows. When rows are short, the same runner command is launched again, and it continues from where it stopped.